**`CLAUDE_CODE_MAX_MCP_DESCRIPTION_LENGTH`**

`CLAUDE_CODE_MAX_MCP_DESCRIPTION_LENGTH` is an environment variable that was added in Claude Code 2.1.280 on September 22, 2026. It changes the cap that Claude Code places on two kinds of text from MCP (Model Context Protocol) servers: tool descriptions and server instructions. Without the variable, that cap is 2,048 characters. Its scope is the whole session, so a changed value covers every MCP server in the session at once.